**Review problems suited to a critique playground**

A spec may have unclear requirements, missing edge cases or ambiguity. A README can be checked for documentation quality, missing sections and unclear explanations, and a proposal for structure, argumentation and missing context. With a SKILL.md file the focus is skill definition quality, completeness and clarity, while code comments are judged on docstring quality and inline comment usefulness. These five kinds of review are the example use cases named in the document-critique template of Anthropic's playground plugin.